**Comparing the Tool Families in the Ahrefs Plugin for Claude**

The Claude marketplace listing for the Ahrefs plugin names its tools individually. Most of them share one of three prefixes, which makes them easy to compare as families.

| Family | Prefix | Tools listed |
|---|---|---|
| Brand Radar | `brand-radar-` | 9 |
| Keywords Explorer | `keywords-explorer-` | 6 |
| Management | `management-` | 5 |

Brand Radar is the largest of the three. Three of its tools stand alone: `brand-radar-ai-responses`, `brand-radar-cited-domains` and `brand-radar-cited-pages`. The other six form history and overview pairs for three measures. Impressions have `brand-radar-impressions-history` and `brand-radar-impressions-overview`, mentions have `brand-radar-mentions-history` and `brand-radar-mentions-overview`, and share of voice, shortened to "sov", has `brand-radar-sov-history` and `brand-radar-sov-overview`.

Keywords Explorer follows a different pattern. It has one overview tool, `keywords-explorer-overview`. Three more are named for kinds of terms: `keywords-explorer-matching-terms`, `keywords-explorer-related-terms` and `keywords-explorer-search-suggestions`. The last two are named for volume: `keywords-explorer-volume-by-country` and `keywords-explorer-volume-history`.

The management family is the smallest. Three of its names refer to projects: `management-projects`, `management-project-keywords` and `management-project-competitors`. The remaining two are `management-keyword-list-keywords` and `management-locations`.

Four listed tools belong to none of these families. Two share the `public-crawler-` prefix, namely `public-crawler-ips` and `public-crawler-ip-ranges`. The other two, `batch-analysis` and `doc`, share a prefix with no other tool in the Ahrefs listing.